Every question sent to a city transit help line starts a fresh conversation, and the C# backend attaches a timetable server to it. Claude Opus 5.6 turned down the server's label, `localhost:8080`, so the developer changed it to `timetable` in the server list and left the rest of the request alone.

That edit covers half of the fix. With the MCP connector, a server name that Claude Opus 5.6 rejects has to be renamed in two places for new conversations: the `mcp_servers` parameter and the `tools` parameter. The spelling depends on the SDK language:

- **C#:** `McpServers` and `Tools`
- **Go:** `MCPServers` and `Tools`
- **Java and PHP:** `mcpServers` and `tools`

The transit developer sets `timetable` in both `McpServers` and `Tools`. A conversation that is already running needs a further rename, in the `mcp_tool_use` blocks that are sent back.